Building an access catalog for a travel booking company, a developer pulls every named set of connectors and repositories that Claude can use in Slack and assumes that the count is final. These sets are Claude Tag Bundles, and the List Bundles endpoint of the Claude Tag API returns them. The API is a beta available to Claude Enterprise organizations only, and an audit needs an Enterprise Admin API key with just the `read:claude_tag` scope.

Reading every page of the list still won't produce every Bundle. The API omits Bundles that Claude Tag manages itself, such as one that it creates for a channel. A missing Bundle of that kind isn't a pagination bug in the developer's code. The catalog should state that it excludes Bundles managed by Claude Tag, so readers don't take it as Claude's full access.